**Q: Cleaning up after a demo. Which Anthropic organization resources get archived for good by `terraform destroy`, and do any take keys with them?**

Four types in the Anthropic Terraform provider are archived permanently, and two of those take keys along:

- `anthropic_workspace`: archived with its Developer API keys.
- `anthropic_service_account`: archived with its service account keys.
- `anthropic_federation_issuer`: archived.
- `anthropic_federation_rule`: archived.

An `anthropic_telemetry_destination`, which represents an OpenTelemetry destination, is deleted instead of archived.

Some resources also have deletion protection, and it's on by default. While it's on, `terraform destroy` stops with an error instead of archiving or deleting that resource. Before going ahead, check whether anything still depends on the keys that would be archived.